Before a cash meeting, a wholesaler's controller wants two views: what the company owes suppliers and how late it is, and what customers owe and how late they are.

The Arfiti plugin for Claude has a command for each side, and both use format_aging.py.

```
/aged-payables
/aged-receivables
```

`/aged-payables` presents the server's AP (payables) aging. It shows certification, vendors overdue by 1+ days, amounts coming due and credits, and it can optionally add days payables outstanding over the real period. `/aged-receivables` presents the server's AR (receivables) aging with certification, overdue (1+ days) figures and credits. It can optionally add days sales outstanding over the real period, and it includes example follow-up that is labelled as such. In both reports, an item counts as overdue once it is one or more days late.